Our escalation contact for IP matters changed. Do I need to redo the whole setup interview in the IP Legal plugin?

No. The IP Legal plugin for Claude includes a `customize` skill for this kind of edit. It offers guided customization of your IP practice profile, which is the profile that the `cold-start-interview` skill writes after learning your practice, and it lets you change one thing without re-running that interview. Escalation contacts are among the items it can adjust. Others include your risk posture, your portfolio scope and your brand protection strategy.